Two subjects fall under the Analytics APIs in Claude administration. One is Claude Code use. The other is how people use Claude in Claude Enterprise, the kind of organization meant for Claude apps such as claude.ai. An administrator writing a reporting program therefore looks to the Analytics APIs in either case, after obtaining a credential. Token usage and cost are reported by a different interface, the Usage and Cost Analytics API.